**Worked Example: Planning a Regional Briefing with the Oxford Economics Connector**

Suppose an analyst wants to prepare a short briefing in Claude on the outlook for two regions, drawing on Oxford Economics sources. She plans the work around the Oxford Economics MCP connector, the Claude marketplace plugin that links Claude to that company's content.

Her first task concerns access. Following the plugin's listing, she contacts Oxford Economics about upgrading her organisation's account for MCP access, using https://www.oxfordeconomics.com/ai-data-solutions/.

Next she sorts the parts of the briefing by the tool, or named connector function, whose description matches each part.

The briefing needs a table that sets the two regions side by side. That matches EconomicData, which returns numerical economic data and forecasts and supports cross-region comparisons. She also wants one headline forecast figure, and the same tool covers requests for a single indicator.

The briefing then needs paragraphs that explain the outlook. That matches EconomicAnalysis, whose answers are narrative and grounded in Oxford Economics reports and research.

Finally she checks her outline against the outputs that the listing says the connector can be used to generate from Oxford Economics sources. Her opening summary, her data table, her passage of report-backed analysis, her notes on assumptions and risks, and her conclusions all appear on that list. Concise explanations are named there too, so she adds one to accompany the headline figure.